Keeping a close watch on how Claude API keys are being used is a recurring task, because anyone who obtains and uses a key incurs charges on the owner's behalf. Anthropic's recommendation is to check two pages in the Claude Console on a regular basis. One is the Usage page, found at platform.claude.com/usage, and the other is the Logs page, found at platform.claude.com/logs.